The Levels connector shows a user more than glucose data in Claude. It lets the user view lab results and biological age, summaries of health documents, their program and habits, insights from the app, and message threads with a coach. One limit applies to the last item: coach message threads are read only through the connector. Levels is a service that connects a continuous glucose monitor, food logs and lab results.